Grace is a contractor joining a client whose developers reach Claude Code through Microsoft Foundry. On her first day the terminal shows `ChainedTokenCredential authentication failed`, a phrase that means nothing to her.

On Foundry, this error most likely means that her current shell isn't authenticated with the provider. She has two routes, and either one is an option. If she uses a key, she confirms that the environment variable `ANTHROPIC_FOUNDRY_API_KEY` is set. Otherwise she signs in with the Azure CLI, which lets the default credential chain (the lookup that searches for her account's credentials) find her account:

```bash
az login
```

Grace wasn't given a key, so she runs `az login` and starts Claude Code again.